Crash and error reports from the Claude for M365 add-in go to a domain that an IT team can choose to leave blocked, and degraded diagnostics are the only consequence of doing so. This holds whether the organization signs in with Claude accounts and uses the Anthropic API (1P) or signs in with Microsoft Entra ID and uses a third-party platform (3P). The optional domain is `o1158394.ingest.us.sentry.io`.